On Claude Models on Google Cloud (Anthropic managed), the Enterprise Frontier Safeguards (EFS) beta requires customer-owned storage for Sealed Safety Data, Transcripts, and Safety Cases alike. Customer-owned storage is a bucket in your own cloud account. Sealed Safety Data is prompts, responses, and model reasoning encrypted in Anthropic's format. A Transcript is a readable copy of a prompt and response. Safety Cases are items that your team reviews.